**Q: Jus AI by Jus Mundi (Light Mode) for Claude: that's just one tool, right? What's it called?**

Yes, there is one. The Tools list for Jus AI by Jus Mundi (Light Mode) in the Claude marketplace contains a single name:

```
legal_research
```

The name is written in lowercase, with an underscore between the two words. The listing that contains `legal_research` offers Jus Mundi's Light AI mode, which Jus Mundi says is built for speed, and is aimed at international arbitration work. No second tool appears alongside `legal_research` on that Claude marketplace page.